Anthropic's earnings-analysis skill (earnings-reviewer plugin, anthropics/financial-services) keeps the earnings update narrow in scope. Its best-practices guide says the report should be concise and focused on quarterly results, not an initiation-length report, and warns "Don't spend 3 pages explaining what the company does". The guide also asks the writer to reference management commentary from the earnings call instead of analyzing only the press release, and to note relative performance if similar companies have already reported.